`requestDisplayMode({ mode: "fullscreen" })`, called through the MCP Apps SDK by a view that is already in Claude's side panel, leaves the view in the side panel. A view is one rendered instance of an MCP App's UI, and the side panel is the area next to the conversation on the web and in Claude Desktop. The call returns `fullscreen` as its `mode`, which is also the mode that Claude reports for a side panel view. In this TypeScript, `app` is the view's `App` instance:

```ts
// The view is currently in the side panel
const { mode } = await app.requestDisplayMode({ mode: "fullscreen" });
console.log(mode); // "fullscreen"; the view has not moved
```